"The last button won't respond," Amara tells her co-founder. She is the Admin of their Claude Console organization, Northwind Tutors, and has almost finished closing it, but clicking the final button in the pop-up does nothing.

The button is waiting for a typed confirmation. To confirm deletion of a Claude Console organization, the Console Admin must type "delete [your org name]" as indicated in the modal. For Amara's organization the text is:

```
delete Northwind Tutors
```

Typing the phrase makes the button clickable, and she then clicks "Delete this organization." This step comes after clicking "Delete organization" on platform.claude.com/settings/organization and then "Acknowledge & continue." An "Organization deleted" confirmation follows. The deletion affects all members of Northwind Tutors and cannot be reversed after seven days, so notifying them and backing up data should already be done.